**Quick one for a feature spreadsheet I'm filling in: what goes in the data handling columns for Claude's interleaved thinking?**

Both columns get "Eligible", and one needs a footnote. Interleaved thinking, the Claude Platform feature in which Claude reasons about a tool result before its next call or its answer, has these data handling statuses:

| Item | Status |
| --- | --- |
| Zero data retention | Eligible, with restrictions that apply to Covered Models |
| HIPAA | Eligible |

If your sheet has an endpoint column, enter `/v1/messages`, which is the applicable endpoint. Keep the Covered Models restriction attached to the zero data retention cell, because that eligibility is qualified and a bare "yes" would drop the condition.